In a text adventure game built on the Claude API, the narrator sometimes goes silent because the model declined a player's request. The developer's patch catches the refusal, opens a second call to a different model and stitches the two outputs together by hand.

Server-side fallback, a beta feature of Claude Platform, moves that retry onto the server. A refused request is tried again on another model within the same API call. With `claude-sonnet-5-5`, one of the supported models, the game sends `fallbacks="default"` and the beta header `server-side-fallback-2026-07-01`.

Because the game streams its narration, timing matters. The second model may step in after some of the first model's text has already reached the player, so one stream can carry words from both. A stop reason of `refusal` remains possible and means that no model answered. The beta runs on the Claude API and on Claude Models on Google Cloud (Anthropic managed).